A newsroom developer named Tomasz has several agents checking claims in parallel. When one of them finds that a quoted figure was retracted, the others keep working from it, and his workaround is a shared text file that he hopes they reread. The Claude Cookbook recipe "Multi-agent teams under latency pressure and budgets" gives every agent a client-side tool, `send_message`, for messaging one or more teammates. In Python, its `tool` helper takes a name, a description, the properties and the required list:

```python
SEND_MESSAGE = tool(
    "send_message",
    "Send a message to one or more other agents on your team. It is appended to their next "
    "tool result.",
    {
        "recipient_ids": {"type": "array", "items": {"type": "string"}, "minItems": 1},
        "content": {"type": "string"},
    },
    ["recipient_ids", "content"],
)
```

Both parameters are required, and `recipient_ids` needs at least one entry. Each recipient sees the message appended to its next tool result.